**First custom search tool for a Claude agent: what should it send back?**

*Beginner question. My tool looks things up in our help center for an agent running in Claude Managed Agents. How do I format the hits?*

Wrap each hit in a `search_result` block, a content type holding a source, a title and an array of text blocks, and return the blocks in a tool result such as a `user.custom_tool_result` event. Every block must have a `citations` field, with `enabled` set to `true`:

```json
{
  "type": "search_result",
  "source": "https://example.com/article",
  "title": "Article Title",
  "content": [
    { "type": "text", "text": "The actual content of the search result..." }
  ],
  "citations": { "enabled": true }
}
```

Two limits to know up front: Managed Agents rejects the `user.message` route for these blocks and takes them only in tool results, and `agent.message` events contain no citations even with this setting on.